**A client emailed me a budget spreadsheet (.xlsx), a plain memo (.docx) and a brochure (.docx with pictures). How should each one reach Claude?**

None of the three can go into a `document` block as it is, since that Claude Messages API block doesn't support .docx or .xlsx files.

For the spreadsheet and the memo, convert each file to plain text and include the content directly in your message. The brochure needs a different route: convert it to PDF first. Claude's PDF support has built-in image parsing, which covers the pictures, and the PDF route also lets you use citations from the document. You can upload that PDF through the Files API as `application/pdf` and reference its `file_id` in a `document` block.